`calculated-result` is the Allotrope Simple Model (ASM) field that stores calculated or derived data, meaning values computed from raw measurements. The field classification guide in the Bio-Research plugin's instrument-data-to-allotrope skill lists six kinds of value that use it, each with an example: viability % (95.2%), concentration from a standard curve (125 ng/µL), the 260/280 ratio (1.89), relative quantity (2.5x), % recovery (98.7%) and CV% (2.3%).